Rolling back a self-hosted Claude Managed Agents deployment means writing commands with the old release's names, not the current ones. Check which version you are returning to. If the target is 0.15.0 or earlier, refer to the server's Docker Compose service as `cma-onprem` wherever you would now write `cma-server`. If it is 0.14.0 or earlier, also run `cma-onprem-admin` where newer releases use the `cma-server-admin` command.